**Q: What values does the Zoom plugin's example put in the init params for the Zoom Video SDK for Linux? I'd like a starting point for my bot.**

The example in the Zoom plugin's video-sdk skill (part of Anthropic's knowledge-work-plugins repository) fills six fields of `ZoomVideoSDKInitParams`, the structure passed to `initialize()`. It points `domain` at `"https://zoom.us"`, sets `enableLog` to `true`, and gives a `logFilePrefix`. The three raw data memory modes, for video, share and audio, are all set to `ZoomVideoSDKRawDataMemoryModeHeap`. Here `video_sdk_obj` is the `IZoomVideoSDK` object returned by `CreateZoomVideoSDKObj()`:

```cpp
ZoomVideoSDKInitParams init_params;
init_params.domain = "https://zoom.us";
init_params.enableLog = true;
init_params.logFilePrefix = "bot";
init_params.videoRawDataMemoryMode = ZoomVideoSDKRawDataMemoryModeHeap;
init_params.shareRawDataMemoryMode = ZoomVideoSDKRawDataMemoryModeHeap;
init_params.audioRawDataMemoryMode = ZoomVideoSDKRawDataMemoryModeHeap;

video_sdk_obj->initialize(init_params);
```